Mass adoption of AI in financial services was the goal that CTO Conor Burke set out in an Anthropic customer case study. To reach that vision, his company intended, as of the case study, to grow its set of Claude-powered agents so that fraud, credit, and compliance workflows would be automated and improved. The suite in question was the AI Risk Agents, made by Inscribe.